**Threat model for wrapped MCP tools**

*Security review question: which parts of a wrapped MCP tool should we treat as attacker-influenced? I've listed the results only.*

Add the name and the description to your list. When an MCP tool is declared as a custom tool in Claude Managed Agents (beta), all three enter the model's context, as they do for any other tool, and all three are untrusted input.

The exposure extends past the MCP tool itself. That text can influence what the agent does with the rest of its tools, including `bash` on the host of your self-hosted sandbox worker. For that reason, wrap only servers that you operate or trust, and declare only the tools that you intend the agent to use.